**What comes with Ad Library by Markifact?**

The plugin, listed in the Claude marketplace by Markifact, bundles three parts: one connector and two skills. The connector is named Markifact and connects to api.markifact.com. The first skill, `ad-library`, searches public ad libraries through Markifact for competitor ad research. The second, `getting-started`, explains how to use the Markifact plugin and is meant for onboarding or guidance on the plugin's workflow. Together, these pieces let you search the Meta Ad Library and other ad libraries from within Claude.